A recent bootcamp graduate has been given access to Claude with an Apache Airflow add-on, and she is staring at an empty prompt with no idea what to ask first.

The add-on is Astronomer Data Agents, and its listing in the Claude plugin marketplace suggests six prompts to try (a DAG is an Airflow pipeline definition):

- "Write a DAG that loads CSV files from S3 into Snowflake on a daily schedule"
- "Debug why my etl_pipeline DAG failed last night"
- "Trace where the orders_fact table gets its data from"
- "Profile the customers table and check data quality"
- "Migrate my Airflow 2 DAGs to Airflow 3"
- "Set up a new Astro project and deploy it locally"

Plain sentences work because the plugin's skills are invoked automatically based on prompts. With no project yet, she can begin with the last one.